The Zoom Number Management API, as counted by the Zoom plugin's reference in `anthropics/knowledge-work-plugins`, has 28 endpoint operations, 17 path templates and 6 tags, which are the groups the operations are sorted into. By tag, Cloud Peering Provider Exchange has 5 operations, Phone Numbers has 6, Phone Plan has 1, Setting has 4, SMS Campaigns has 4 and SMS Consent has 8.